**Five ways to deploy an MCP server**

Remote HTTP, elicitation, MCP app, MCPB and local stdio are five deployment models for a Model Context Protocol (MCP) server. A developer who is unsure which one fits a project can get a recommendation from this list during the second phase of a guided workflow. The skill that gives the recommendation is `build-mcp-server`, the core of the MCP Server Dev plugin in the Claude plugin marketplace.